Creating, modifying, deleting, bulk exporting and sending customer interaction data are all outside what Claude can do through InfiniteWatch's connector. Retrieval and analysis of existing InfiniteWatch data are the operations it supports. For that reason the Claude marketplace listing calls the connector, named InfiniteWatch MCP, read-only.